**The value `2026-10-21` in an API key lookup**

In Anthropic's example curl request to `GET /v1/organizations/api_keys/{api_key_id}`, the date-shaped string `2026-10-21` appears in one header:

```bash
-H 'anthropic-version: 2026-10-21'
```

Sending this header is not mandatory, though an Admin API key is. The string is the value of `anthropic-version`, an optional header of the Admin API's Retrieve API Key endpoint, which returns information about a single key in your organization.